The `anthropic-version` header is an optional string on the Claude API's Delete a Telemetry Destination endpoint, `DELETE /v1/organizations/telemetry_destinations/{destination_id}`. The reference curl examples include it with the value `2026-10-21`, written like this:

```bash
-H 'anthropic-version: 2026-10-21'
```

That same value appears in the examples for the Claude API, for Claude Platform on AWS, and for Google Cloud (Anthropic managed).